**Claude Files API upload with no filesystem path available?**

*Our PDFs live as blobs, never as files on disk. Every Java example I've seen uses `Paths.get`, so I assumed a path was mandatory.*

A path is only one of three options. `FileUploadParams.builder()` in the Claude Java SDK accepts `.file(byte[])` and `.file(InputStream)` as alternatives to `.file(Paths.get("/path/to/doc.pdf"))`. Choose whichever form your content is already in:

```java
// pdfBytes is a byte[]
FileMetadata fromBytes = client.files().upload(
    FileUploadParams.builder().file(pdfBytes).build());

// pdfStream is an InputStream
FileMetadata fromStream = client.files().upload(
    FileUploadParams.builder().file(pdfStream).build());
```

Both calls go through `client.files().upload(...)` and return a `FileMetadata`, whose `id()` identifies the uploaded file. The Files API is out of beta; running this code with no beta header requires SDK 2.56.0 or later.